The head of growth at a subscription app has plenty of people on the no-cost plan and few who upgrade. His team proposes improving AI output quality, and he doubts that happier users would show up as paying customers.

Gamma, an AI-powered presentation platform, reported that link in Anthropic's customer story. After an A/B test, a comparison of two versions, came out positive for Claude 3 Haiku against its existing solution, Gamma quickly shipped the new version of its app to production. Co-founder Jon Noronha stated the outcome this way: "Claude has driven 30% improvement in user satisfaction, which has translated into a 20% improvement in our free-to-pay conversion rate." The conversion rate here refers to users moving from free to paid. These figures are Gamma's own results as Noronha described them.